**Chart 3.0.0: where Anthropic's tunnel support begins**

Chart 3.0.0 marks the lower limit of Anthropic's support for MCP tunnels in Claude Enterprise. The Helm chart in question is named `tunnel`, and support applies to version 3.0.0 itself and to every later chart version. The limit can be raised at some point, and Anthropic gives notice before doing so.